**When to attach a customer-managed key**

*Q: We were planning to launch our Claude Platform workspace first and add our own encryption key a bit later. It kicks in the moment we save, doesn't it?*

Don't count on that for a live workspace. If the workspace is already serving traffic, a customer-managed key (CMEK) can take up to a day to take effect. Reverse your plan: create the key in your key management service, register it with Anthropic, attach it to the workspace on the Data retention page of the Claude Console, and only then start sending traffic. The same order applies to every workspace that will use the key, since each one gets the key attached separately.